**Q: I don't have a lawyer at all. Does the employment-legal plugin's setup tell me where to look for one?**

It does. If you choose "non-lawyer without regular attorney access", the cold-start-interview skill in Anthropic's claude-for-legal employment-legal plugin has Claude point you to your professional regulator, noting that most offer a lawyer referral service as the fastest starting point. It names the state bar in the US, the SRA or Bar Standards Board in England & Wales, and the Law Society in Scotland, Northern Ireland, Ireland, Canada and Australia, or your jurisdiction's equivalent. Many offer free or low-cost initial consultations, it adds.

Small businesses are directed to local law school clinics and equivalents like SCORE mentors in the US. Individuals are told that legal aid organizations cover many practice areas.